A payments team sees its agent handle the same charge twice. Farid traces it to their MCP server, which reports each Stripe event once when the upstream webhook fires and again during a later backfill, creating a fresh random identifier each time.

The MCP Events extension (SEP-3415, Final, created 2026-10-05) addresses this through `eventId`, the server-assigned identifier on every delivered event. When the upstream source provides a stable event identifier, the server SHOULD use that value. Examples are a Stripe `evt_*`, a GitHub delivery GUID, a Kafka offset and a Gmail message ID.

Farid changes the server to pass the Stripe `evt_*` value as `eventId`. The webhook emit and the poll backfill then carry the same ID, and client-side deduplication within the subscription works. A server SDK generates an `eventId` only when the author supplies none.